**Q: I found a file called INC-2016.md in the anthropics/oncall-kit repo, about a frozen queue. Is that a real outage someone had?**

No, the incident is invented. Anthropic's On-Call Kit repository on GitHub keeps fictional incident threads as test fixtures under `test-fixtures/corpus/threads/`, and INC-2016.md is one of them. Its heading carries the label "FICTIONAL — test fixture" next to the date 2026-05-30.

The file is a short made-up alert thread covering one incident from start to finish. An alerts-bot reports `mq-stall` firing at 22:24, and a responder named Priya Shah checks the `mq.depth` panel, the coordinator logs and the releases feed. She traces the frozen queue to a stale lease left by a coordinator deploy, clears the lease, and resolves the incident at +27m with metrics back to baseline.